Olivia administers her company's Claude organization and went to the Claude Code page in admin settings to change whether cloud sessions could be shared. The toggle she remembered was gone. It had moved, not disappeared. In the Claude Code 2.1.273 release of September 15, 2026, Claude Code on the web relocated the admin setting named "Share cloud sessions" from the Claude Code page to Data and privacy. The move also widened who could handle it: Data and privacy admins could manage the setting there as well. Olivia's fix was to open Data and privacy and look for "Share cloud sessions," or to hand the task to a colleague with the Data and privacy admin role.